**When Claude's result misses: where to learn to refine prompts**

A prompt does not always produce the result its writer wanted, and revising it is a skill that can be learned. Writing a clear prompt in the first place is another, and applying the AI Fluency framework to get better outcomes from Claude is a third. All three are stated objectives of one Claude Academy course on using Claude for everyday work, Claude 101.